**Q: Reviewing a coworker's Python code, I see `output_format=Classification` with no quotes and no parentheses. Typo?**

That line is correct. With structured outputs on Claude Platform, the response follows a schema that travels with the request, and in the Python SDK the `output_format` argument of `client.messages.parse()` takes a Pydantic `BaseModel` subclass directly. `Classification` is the name of that class, and its fields define the shape of Claude's answer.

```python
class Classification(BaseModel):
    category: str
    confidence: float
    tags: list[str]
    sentiment: str


response = client.messages.parse(
    model="claude-opus-5-6",
    max_tokens=1024,
    output_format=Classification,
    messages=[{"role": "user", "content": "Classify this feedback: Setup took five minutes."}],
)
```

What gets passed is the class itself, which is why neither quotes nor parentheses appear. Here it tells `claude-opus-5-6` to answer with a category, a confidence score, tags and a sentiment.